# Using Claude Code with a Self-Hosted GitHub Instance

GitHub Enterprise Server (GHES) is a GitHub instance that an organization manages and hosts itself. Claude Code supports GHES, so an organization can work with repositories on its own instance instead of on github.com. This support is available for Team and Enterprise plans.

The connection is made once for the organization. After an Owner connects the GHES instance, developers can run cloud sessions and receive automated code reviews with no per-repository configuration. A developer starts a cloud session either at claude.ai/code or from the terminal:

```bash
claude --cloud
```

Teleport sessions are supported as well. The `--teleport` flag moves a session between the cloud and the terminal.

Code Review, the Claude Code feature that reviews pull requests automatically, gives GHES repositories the same PR reviews that github.com repositories get. It is enabled under **Organization settings > Claude Ship**, and its configuration is the same one used for github.com.

Two other supported features come with conditions:

- **Claude Security** works with GHES, but its availability is narrower than GHES support in general. It is in public beta for Enterprise plans, at claude.ai/security.
- **Plugin marketplaces** can be hosted on the GHES instance. The credentials they require differ by surface, so the requirements for one surface should not be assumed to hold for another.